A telemetry collector that does not accept cross-origin requests from an agency's Claude for Government host misses a requirement that applies to one product, Claude for Microsoft 365. Administrators who want telemetry from that product need the collector to allow those requests. Whichever Claude for Government product is sending, the agency can tell which person a piece of telemetry relates to, because the member is identified in every record the collector receives.